Searching the web, fetching a page or executing code for Claude usually asks nothing of the developer's application beyond reading the results, because Anthropic handles execution. That convenience has a limit in the Claude API: it does not hold when such a call shares a group of parallel tool calls with a client tool, meaning a tool that the application runs. Tools with this Anthropic-run behavior are server tools, and examples include `web_search`, `web_fetch`, `code_execution` and `tool_search`.